**Finance now wants per-case spend for an eval that we set up last month with `/claude-api build-eval`. We didn't select cost back then. Are we stuck?**

You aren't. The side-channel metrics chosen during setup are stored as `perf_fields` in `_state.json`, and that selection only governs what is displayed as columns in the report's full viewer and hillclimb's status table.

Whatever you picked, the runner records `model` and `usage` regardless. Since those two fields were captured all along, `cost_usd` can be added afterwards when someone changes their mind, as your finance team just did. Leaving cost out of `perf_fields` kept a column out of the report for your Claude app's eval, and the model and usage data behind it were still recorded.